**Q: I installed Anthropic's small-business plugin. How does the growth-pulse skill decide what counts as good or bad performance?**

It relies on a reference file, `small-business/skills/growth-pulse/reference/thresholds.md`, in the GitHub repository anthropics/knowledge-work-plugins. The file sets status cutoffs, expressed as green, yellow and red, for five views of a business: channel trend, funnel conversion, campaign return, product performance and customer sentiment. Each view contains its own metrics; campaign return, for instance, covers return on ad spend and the trend in cost per lead. The file describes these numbers as SMB (small and medium-sized business) defaults and says they should be tuned to the owner's actual targets.